**Using one organization-scoped key for agents and workspaces**

Two separate conditions decide what an organization-scoped personal or service account key can do in the Anthropic Terraform provider on the Claude API. Workspaces are manageable when the user or service account that owns the key holds the admin organization role. Claude Managed Agents resources are off limits until the provider block names a workspace:

```hcl
provider "anthropic" {
  organization_id = "00000000-0000-0000-0000-000000000000"
  workspace_id    = "wrkspc_00000000000000000000000"
}
```

The argument that makes the difference for agents is `workspace_id`.